**One of my requests is failing and I can't tell which one. Does the ngrok plugin let Claude help with that, or is it just for getting things online?**

The ngrok plugin covers debugging too. Its listing in the Claude marketplace says a user can ask Claude to "see exactly which request failed and why," which addresses both identifying the failed request and finding the reason for the failure. This matches the listing's summary line, which includes "debug every request." The plugin's reach also extends beyond a user's own network: the listing says a user can ask Claude to connect to devices or APIs in customer networks.